**How to log file verdicts from an Inference hooks server (Python)**

A log line per verdict is useful, provided that it records the right fields and is read the right way. This applies to Claude Enterprise organizations that have Inference hooks file checks (beta) on, where each covered upload reaches the AI security server as a file frame.

```python
import logging

def log_file_verdict(frame: dict, action: str) -> None:
    found = frame["file"]["sensitivity_labels"]
    labels = [
        (label["label_id"], label["entra_tenant_id"])
        for label in found.get("labels", [])
        if label["type"] == "mip"
    ]
    logging.info(
        "request_id=%s action=%s label_result=%s labels=%s",
        frame["request_id"], action, found["type"], labels,
    )
```

1. **Leave out `actor`, `file_name` and `content`.** All three can hold personal data and don't belong in general-purpose logs, so the function never touches them.

2. **Record labels by identifier.** A `"mip"` entry is a Microsoft Purview Information Protection label. Its `label_id` is a lowercase GUID without braces, and `entra_tenant_id` gives the named tenant's GUID in that form. Expect `None` in Python when the label doesn't name exactly one tenant as a GUID.

3. **Read each line as one frame.** A single file can arrive in several frames, each with its own `request_id` and verdict. A document attached in a chat or a project can yield two frames that nothing links, and uploading it again yields another.

4. **Don't add an "is replacement" column.** The frame can't fill it. For an upload that replaces a stored file, `file_name` is the stored file's name while the other `file` fields describe the new file, and nothing distinguishes this from a new upload.

5. **Never feed the log back into decisions.** Decide from the frame alone so that the same file gets the same answer each time.